**Database status and enabling in the Lovable connector**

Databases account for two of the 24 tools in Lovable's connector for Claude. One is named for enabling a database, `enable_database`, and the other for getting database status, `get_database_status`. No other tool on the list has "database" in its name. The pair belongs to the Lovable MCP Server, offered in the Claude marketplace through an "Add to Claude" option for building and deploying Lovable apps.